# What a user message holds in the Claude API C# SDK

A user turn that carries more than a sentence of text is built from content blocks, which are typed pieces of input. In the Anthropic C# SDK they share one container: the `List<ContentBlockParam>` assigned to the `Content` property of a `UserMessageParam`. Text (`TextBlockParam`), pictures (`ImageBlockParam`), documents (`DocumentBlockParam`) and search results (`SearchResultBlockParam`) are all entries in that same list.

The list has to be constructed by name. Assigning a bare collection expression, `Content = [...]`, to the message fails with compiler error CS9174. The restriction is narrower than it first looks, because the `Messages` property of `MessageCreateParams` accepts `[...]`, and so does the inner `Content` of a search result.

```csharp
Messages =
[
    new UserMessageParam
    {
        Content = new List<ContentBlockParam>
        {
            new ImageBlockParam { Source = new UrlImageSource { Url = "https://example.com/chart.jpg" } },
            new SearchResultBlockParam
            {
                Source = "https://docs.example.com/api",
                Title = "API Reference",
                Content = [new() { Text = "Rate limit: 1000 requests per hour." }],
                Citations = new() { Enabled = true },
            },
            new TextBlockParam { Text = "Does the chart stay under the rate limit?" },
        },
    },
],
```

Two of these blocks have a property called `Source`, and it holds different things. On an image it is one of three objects: a `Base64ImageSource` with `Data` and a `MediaType` such as `MediaType.ImagePng`, a `UrlImageSource` with `Url`, or a `FileImageSource` that refers to a Files API id. On a search result it is written as a string, here a URL, and it sits beside `Title`, the list of text items in `Content`, and `Citations`.